If the question is about limits on a single workspace rather than the whole Anthropic organization, the Claude Admin API answers it under the workspace's own path. Put the workspace ID in place of `{id}` and send `GET /v1/organizations/workspaces/{id}/rate_limits`. CLI users run `ant beta:organization:workspaces:rate-limits list`, and Python developers pass that ID to `client.beta.organization.workspaces.rate_limits.list(workspace_id)`.